**Code review question: a teammate says effort is part of the thinking config in Claude's Rust crate. Is he right?**

He has it in the wrong place. In the Claude API Rust SDK (the beta `anthropic` crate), effort belongs to the output config, which has its own setter on `MessageCreateParams`. Thinking and effort end up as two separate calls on the params:

```rust
use anthropic::types::messages::{
    EffortLevel, OutputConfig, ThinkingConfigAdaptive, ThinkingDisplayMode,
};

let params = params
    .thinking(ThinkingConfigAdaptive::new().display(ThinkingDisplayMode::Summarized))
    .output_config(OutputConfig::new().effort(EffortLevel::High));
```

Here `params` is an existing `MessageCreateParams`. The line to look for in review is `output_config(OutputConfig::new().effort(...))`, with `OutputConfig` and `EffortLevel` imported from `anthropic::types::messages`. Also confirm the chosen level against the model in the request, since the effort settings accepted differ from model to model.